# Worked example: a pull request summary built on live data in Claude Code

A Claude Code skill can collect fresh data before Claude reads it. The feature is dynamic context injection: a placeholder written as `` !`<command>` `` runs as a shell command before the skill content is sent, and the command's output takes the placeholder's place. Claude is given the data itself and not the command.

This skill uses the GitHub CLI (`gh`) to summarize a pull request:

```yaml
---
name: pr-summary
description: Summarize changes in a pull request
context: fork
agent: Explore
allowed-tools: Bash(gh *)
---

## Pull request context
- PR diff: !`gh pr diff`
- PR comments: !`gh pr view --comments`
- Changed files: !`gh pr diff --name-only`

## Your task
Summarize this pull request...
```

On invocation the three `gh` commands run first. The diff, the comments and the list of changed files are written into the prompt, and the task instruction arrives along with them.

Three details shape what ends up in that prompt.

**One pass.** Substitution happens a single time, over the original file. If a pull request comment contains text shaped like `` !`<command>` ``, it is inserted as plain text and never executed, because output isn't scanned again.

**Mixed streams.** Under the default `bash` shell, stderr is merged into stdout. A warning that `gh` writes to stderr shows up in the injected text next to the real output.

**Large diffs.** Output longer than the Bash tool's inline ceiling is not truncated. It arrives as a file path with a short preview.